Before any regional food bank connects its account, the developer of a donation-sorting assistant wants to settle one design point: should the approval also return a token for refreshing access?

In Linked billing, the Claude Platform OAuth beta feature that bills Claude API requests to a customer's organization, the `scope` in the pushed authorization request controls this. There are two choices:

- `billing:attribution` is the Linked billing scope.
- `billing:attribution offline_access` also gets a refresh token. It needs **Offline access** turned on for your app.

Whether you need a refresh token depends on how your back end bills. Deciding early helps, because a later change affects food banks that have already approved. Adding `offline_access` for a customer who is already linked makes a new connection, and that connection replaces the earlier one. A connection is the link between the customer's Claude organization and your user profile. Beta behavior can change.